**Switching corpus tiers without mixing documents**

Moving from one document tier to another in the knowledge-wiki quickstart (anthropics/claude-quickstarts) starts with clearing out `data_room/docs/`. There are two reasons. The wiki build takes in every file present in that folder, and the fetch halts on finding another tier's files. Once the folder is empty, it is refilled with a single `.txt` file for each document by running the fetch script, as in `python3 fetch_data_room.py --tier=core` or the same command with another tier's name.